**Odd one: we gave a group its Claude Code managed settings on Tuesday, but `created_at` shows an earlier date. Isn't that field supposed to be when the group got them?**

Not quite. In the RBAC Group summaries from `GET /v1/organizations/claude_code/managed_settings/rbac_groups`, `created_at` describes the settings document that the group uses: it is the RFC 3339 time at which that document was first stored. The document may have been stored before the group received its settings, so an earlier date is normal.

The value isn't permanent either. If the group gets a different document, `created_at` changes. Don't rely on it as the date a group was given settings. This applies to the Claude Code Managed Settings API, in beta for Claude Enterprise organizations only.